The negotiation with a catering vendor took place in an email chain that Tom, an event planner, has only as a saved PDF. A colleague also sent him a chat discussion as plain text. Connecting Claude to either system isn't possible for him, and he assumes he must write up the decisions himself.

Claude Cowork can still do the work from files. When connectors (links between Claude and a person's tools) aren't an option, exported email chains or pasted threads go into the working folder, a Decisions/ folder that Tom has given Claude access to in the Claude desktop app. He drops in files such as vendor-email-chain.pdf and pricing-thread-export.txt, then asks Claude what was decided, who owns each next step and what is still open. Claude adds the entry to his running decision log.